The bugs component is one of three parts of the Qlane plugin in the Claude marketplace. According to the plugin's listing, it shows what Qlane found on a pull request or on a recent test run. That report covers defects, failing cases and blocked cases, along with the steps to reproduce them and their evidence. After presenting these results, bugs locates the likely cause in the repository.